**Q: On Claude Platform on AWS I pass my workspace as a header when downloading skill content. Do I just copy that header over to Google Cloud?**

Anthropic's examples for the beta Download Skill Version Content endpoint place the workspace differently on those two platforms. Claude Platform on AWS sends it as a header:

```bash
-H "anthropic-workspace-id: $ANTHROPIC_AWS_WORKSPACE_ID"
```

Google Cloud (Anthropic managed) writes the workspace ID into the URL, together with the project:

```
https://claude.googleapis.com/v1/projects/$ANTHROPIC_GOOGLE_CLOUD_PROJECT/locations/global/workspaces/$ANTHROPIC_GOOGLE_CLOUD_WORKSPACE_ID/invoke/v1/skills/$SKILL_ID/versions/$VERSION/content
```

The Google Cloud example includes no `anthropic-workspace-id` header at all; it sends only `anthropic-version` and a Bearer gcloud access token. When porting the zip download from AWS, move the workspace ID into the path after `/workspaces/` and add the project after `/projects/`.